**Q: Nobody has confirmed the bid yet on an inquiry in claude-for-manufacturing. Can a quote still go ahead? What if someone confirmed earlier but things changed since?**

It can, on conditions set by the plugin's intake form contract. `bid_decision_state: draft` means Gate 2, the estimator confirming bid or no-bid at step 5 of the RFQ-to-quote chain, has not been passed. The `quote-build` skill then quotes only if the estimator says to in the run, and it records on the quote that it proceeded on an unconfirmed recommendation.

A confirmation that has been overtaken shows up as `bid_decision_reset` being set. That means the earlier confirmation lapsed, so `quote-build` treats the form as `draft` and names what changed.